**Pointing an agent at a skill's reference files**

**Q:** I split my big Agent Skill into several files and added "see references/ for details" at the bottom of `SKILL.md`. That's enough, right?

**A:** A generic pointer like that is the weaker option. The key is to tell the agent *when* to load each file, by tying the file to a condition it will run into:

```markdown
Read `references/api-errors.md` if the API returns a non-200 status code.
```

That line names a file and a trigger, which makes it more useful than "see references/ for details." It lets the agent pull in context on demand rather than up front. Agent Skills calls this approach progressive disclosure, and a stated loading condition for each file is how it is designed to work.